**Q: What do I get back when I run /brief on one question? A long memo?**

A short, organized one. When you run the Legal plugin's `/brief` skill in Claude Cowork on a specific question (its topic mode), the brief covers three things: what you had decided before, what's different now, and where the two don't line up. It also lists the parts of your prior review that the question affects, which tells you what is reopened. Every point links to the exact source it came from, so you can open that source and check the point yourself before you act on it.